**Worked example: viewing a skill's versions on Google Cloud (Anthropic managed)**

A developer who uses Claude through Google Cloud (Anthropic managed) wants to see which versions exist for one skill. The operation for this is List Skill Versions, whose route is `GET /v1/skills/{skill_id}/versions`.

On this platform the route sits at the end of a longer URL on `claude.googleapis.com`. The prefix names the Google Cloud project, the location `global` and the workspace, followed by `invoke`. The developer sets `ANTHROPIC_GOOGLE_CLOUD_PROJECT`, `ANTHROPIC_GOOGLE_CLOUD_WORKSPACE_ID` and `SKILL_ID`, and lets gcloud print an access token for the `Authorization` header:

```bash
curl https://claude.googleapis.com/v1/projects/$ANTHROPIC_GOOGLE_CLOUD_PROJECT/locations/global/workspaces/$ANTHROPIC_GOOGLE_CLOUD_WORKSPACE_ID/invoke/v1/skills/$SKILL_ID/versions \
    -H 'anthropic-version: 2026-10-21' \
    -H "Authorization: Bearer $(gcloud auth application-default print-access-token)"
```

A successful response has status 200 and places the versions in the `data` array as `SkillVersion` objects. One entry from the endpoint's sample response, where several values are placeholders, reads:

```json
{
  "id": "id",
  "created_at": "2024-10-30T23:58:27.427722Z",
  "description": "description",
  "name": "name",
  "skill_id": "skill_01JAbcdefghijklmnopqrstuvw",
  "type": "skill_version"
}
```

To build a readable table, the developer picks out `id`, `name`, `description` and `created_at` for each entry. The remaining sample fields are `skill_id` and `type`, the latter set to `"skill_version"`. Before treating the table as complete, the developer checks `next_page`, the member beside `data` that holds a string token when another page can be fetched and `null` when no more results are available.